A home screen reminder to import your web app data can reappear in Claude Desktop a few days after you close it or click **Skip for now**. It can keep returning until the import has been run or you have skipped several times; on versions before 2.16120.0, a single skip hides it for good. Clicking **Start import** on it opens **Import & export** in **Settings**. This reminder is the banner titled **Pick up where you left off in Claude for Government Web**.